# How to undo Claude's edits in a Claude Code session

Claude Code records a checkpoint, a restore point for the files Claude edits, automatically as you work. These steps take you back to one.

1. **Open the rewind menu.** Run `/rewind` or `/undo`, which is an alias for it. Pressing `Esc` twice also works when the prompt input is empty; in vim mode, press `Esc` twice from NORMAL mode. Outside vim mode, a double `Esc` with text in the input clears that text and leaves the menu closed. The text goes to your input history, and `Up` brings it back.

2. **Select a point.** The menu lists the prompts you sent during the session. If you ran `/clear` earlier in the same Claude Code process, the list has one more entry at the top, `/resume <session-id> (previous session)`, which resumes the conversation that was active before `/clear`. That entry disappears once you exit Claude Code or resume a different session.

3. **Choose what to restore.**
   - **Restore code and conversation** reverts both to that point.
   - **Restore conversation** rewinds to that message and leaves your current code alone.
   - **Restore code** reverts the file changes and keeps the conversation.
   - **Never mind** returns to the message list and changes nothing.

   The two options that restore code are shown only if the selected checkpoint has tracked file changes to revert.

4. **Continue.** After a restore of the conversation, the original prompt from the selected message reappears in the input field, ready to be edited or sent again.